A recruiting-software company has one Claude organization with two workspaces: one serves its clients' candidate-screening requests, and the other is where employees experiment with Claude. The team believes this split is sufficient to begin offering Anthropic's safeguards to clients.

For Enterprise Frontier Safeguards (EFS) on Claude Platform, it is not. A company that offers EFS keeps customer traffic in one organization and its own internal use of Claude in a second organization. Separate workspaces inside a single organization don't meet the requirement.

In the Verification Portal (https://portal.anthropic.com), the setup steps on the **Enterprise Frontier Safeguards** card can create the internal organization or link an existing one. That link can't be undone, so the admin should check which organization is meant for employee use before linking it, and read up beforehand on what can block EFS for an internal organization.